**Q: We run self-hosted sandboxes, so we're already on "self-hosted Claude Managed Agents," aren't we?**

Those are two different setups, despite the similar names. Self-hosted execution means the sandboxes, where the agent's sessions run, sit on infrastructure you control. Self-hosted Claude Managed Agents goes further: the whole Managed Agents service runs on your own infrastructure.

Your current arrangement is therefore self-hosted execution. When reading about Claude Managed Agents (beta), check which term a statement uses. "Self-hosted sandbox" describes one of the two places an environment can direct sessions to run, the other being an Anthropic-managed cloud sandbox, while "self-hosted Claude Managed Agents" describes hosting the entire service.